In a multiagent session of Claude Managed Agents (beta), `agent_with_overrides` changes the configuration of two kinds of agent. One is the coordinator, the agent that delegates. The other is any copy of itself that the coordinator spawns through a `{"type": "self"}` roster entry. Agents that the roster references by ID are outside its scope, whether they appear as a bare string such as `"agent_abc123"` or as a `{"type": "agent", "id": ...}` object. Each of them runs with the configuration it was created with, whatever the session overrides.